**Which parts of a reported finding are always present**

An application that displays findings from the TypeScript Agent SDK can count on a file name, a summary and a failure scenario for each one, in the string fields `file`, `summary` and `failure_scenario`. Anything else may be missing, including the `line` number, `short_summary` and `category`. A finding can be rated `"important"`, `"pre_existing"` or `"nit"` under `severity`. It can be judged `"CONFIRMED"` or `"PLAUSIBLE"` under `verdict`, written in capitals. It can also end as `"fixed"`, `"skipped"` or `"no_change_needed"` under `outcome`. These objects fill the `findings` array of `ReportFindingsOutput`, the result of the `ReportFindings` tool, which needs Claude Code v2.1.196 or newer.